A lecturer who has only seen single-attempt answers to hard proof problems asks what a more serious solving process looks like and when it stops. Step 2 of the math-olympiad skill's workflow, in Anthropic's anthropics/claude-plugins-official repository, launches 8-12 attempt agents in parallel. Each one iterates internally: it solves, self-improves by rereading and fixing gaps, self-verifies as a strict grader, and corrects. An agent stops when self-verification passes clean twice, after 5 rounds, or when its approach is fundamentally wrong. One that fails or times out is retried once, because transient failures happen. The skill calls this the Yang-Huang structure and says it achieves 85.7% on IMO. Its reasoning is that one-shot solving isn't enough and per-attempt refinement matters.